The prompt evaluator in the Anthropic Console lets users test their prompts under various scenarios. On October 14, 2024, Anthropic announced an optional "ideal output" column in the Evaluations tab, meant to help benchmark and improve prompt performance. According to Anthropic, the column helps users grade model outputs effectively and consistently on a 5-point scale.